"Which string do I type?" asks a hobbyist who is building a crossword-hint app. One tutorial shows a short model name, another shows a long one ending in a date, and she also plans a version for a publisher that works on Microsoft Foundry.

On the Claude API, both strings reach Claude Haiku 4.5. The short form, `claude-haiku-4-5`, is a convenience alias: a name that resolves to the pinned snapshot `claude-haiku-4-5-20251001`. She can write the alias for brevity or name the snapshot directly with the dated ID.

For the publisher's version, the undated string is what she needs, because `claude-haiku-4-5` is the model ID of Claude Haiku 4.5 on Microsoft Foundry. Claude Platform on AWS uses that same undated ID. Claude Haiku 4.5 is a legacy model, and Claude Haiku 5.5 is the current Haiku.